**Diagnosing a rejected Notion credential by its first characters**

When the Notion MCP (Model Context Protocol) server refuses a Claude Managed Agents vault credential, the token may be valid but intended for another system. Notion's REST API has authentication separate from its MCP server, and the MCP server does not accept a REST integration token as a vault credential. Check the original token that was stored: if it begins with `ntn_`, it is such an integration token and serves only the REST API.